**Which model does Claude Code pick by default on Vertex?**

*We updated Claude Code in mid-July 2026, and sessions on Vertex started on a different model even though nobody touched our config. Was that intentional?*

It was a deliberate change. Claude Code 2.1.207, released July 11, 2026, switched the default model to Claude Opus 4.8 on three platforms: Bedrock, Vertex and Claude Platform on AWS. A Vertex setup that relied on the default would therefore have moved to Claude Opus 4.8 once it reached that version, and the same applied to teams on Bedrock or Claude Platform on AWS. To see whether your install includes the change, check the version number with `claude --version`.